**Q: When I became an MCP Member I needed two sponsors from different companies and nobody objecting for a week. Same process for Maintainer?**

The process differs on both counts. A candidate for Maintainer in the Model Context Protocol project (the steward of a named area such as an SDK, tool, docs area or group) needs just one sponsor, who must be a Maintainer or a Core Maintainer. Approval is different too. Member nominations pass by no-objection from existing Members within 7 days, whereas a Maintainer candidate is approved by Core Maintainers, the people who provide project-wide technical leadership. You also need to meet the role's requirements, including six or more months as a Member with sustained contributions.